**Where else to look for the entry behind `credential_host_restricted`**

`credential_host_restricted` (status `400`) on a credential request is caused by a domain entry that blocks a host, yet an API search through your Bundles may not reveal that entry. The Claude Tag API, in beta for Claude Enterprise organizations only, leaves Bundles that Claude Tag manages out of its listings. Check claude.ai next. If the entry doesn't appear there, ask your Anthropic account team.